The `too_many_connectors` error (HTTP 400) from List Connectors, `GET /v1/organizations/connectors` in the Claude API, can mean that the organization has more connectors than the endpoint can list. A Connector is a remote MCP server that the organization has added for its members. Retrying will not help with this error. List Connectors is part of the beta Connectors API, offered only to Claude Enterprise organizations and not to Claude Platform (Claude Console) organizations or organizations with HIPAA readiness enabled.